`ZoomMtg`, the API object of Zoom Meeting SDK Web Client View, is started in a set order. The app checks browser compatibility, optionally sets the CDN path, preloads WebAssembly modules, and loads language resources. It then calls `init()` inside the `i18n.onLoad()` callback and `join()` inside init's `success` callback. Here `joinPayload` is the object holding the join fields.

```javascript
console.log('Requirements:', ZoomMtg.checkSystemRequirements());
// optional: ZoomMtg.setZoomJSLib('https://source.zoom.us/{VERSION}/lib', '/av');
ZoomMtg.preLoadWasm();
ZoomMtg.prepareWebSDK();
ZoomMtg.i18n.load('en-US');
ZoomMtg.i18n.onLoad(() => {
  ZoomMtg.init({
    leaveUrl: '/meeting-ended',
    success: () => {
      ZoomMtg.join(joinPayload);
    },
    error: (err) => console.error('Init failed:', err)
  });
});
```